Rejected requests that appear right after an SDK upgrade, in code that used to run against Claude Models on Google Cloud (Anthropic managed), can come from a change of API version. Some requests produced by older code are not accepted under the version that the newest major SDK releases send. The recommendation is still to run the latest release of each SDK, bearing in mind that these Google Cloud clients are beta. The API version behind the stricter behavior is `2026-10-21`.